Handing off a task by message and having it keep moving while the user is away is the purpose of an Anthropic research preview. The tasks can be small or large, and at the points that matter the agent holds for the user's ok. Anthropic calls this proactive agent Claude Duet and presents it with the line "Get back to what needs you".